**Sandbox status check in Claude Desktop SSH remote sessions**

The sandbox status check is a question that Claude Desktop 2.26454.0 or later puts to Claude Code on the SSH host: is the sandbox from the Claude Desktop policy turned on and running? An unconfirmed sandbox doesn't end the session. It continues, and shell commands can run outside the sandbox. Administrators have two stricter options: refuse sessions on a host where the sandbox can't start, by setting `sshHostSandboxUnavailable` to `refuse` in Claude Desktop's configuration, or require the sandbox in the host's settings.